**View feedback (MCP connector submissions)**

**View feedback** opens Anthropic's notes on an MCP connector submitted to the Claude directory. A developer selects it in the developer portal when the status is **Changes requested**, where Anthropic left a note to address before resubmitting, or **Not approved**, where the notes say why. A connector that is **Not approved** can be edited and resubmitted. With both statuses the developer acts next.